**An old tutorial versus today's default**

A hobbyist building a birdwatching journal follows an older tutorial in which every file call has "beta" in its path. She only needs to upload photos, list them and delete a few, and wonders whether to copy that style.

Claude Platform's Files API is out of beta and needs no beta header. The SDKs offer it in two namespaces, meaning two entry points on the client, and standard work belongs in the stable one:

| SDK | Stable namespace |
| --- | --- |
| Python, TypeScript, Ruby | `client.files` |
| C#, Go | `client.Files` |
| Java, Rust | `client.files()` |
| PHP | `$client->files` |

The beta namespace serves Files features that are still in beta. Using one means calling through that namespace and passing the feature's beta. An example is `scope_id`, which limits a file list to one session under a Managed Agents beta header. The journal needs nothing of the kind.